GIS Cloud describes itself, in its Claude marketplace listing, as an AI-native, cloud GIS (geographic information system) platform. The listing contrasts it with desktop GIS software: rather than clicking through a desktop application, the user says what they want, and Claude carries it out across the user's whole GIS Cloud account. That reach is said to span the full lifecycle, starting with field data capture and continuing through maps, analysis, apps and reports.